`absent-is-not-zero.md`, the shared guidance in Anthropic's Claude for Manufacturing plugin, ends with an instruction for cases where something genuinely cannot be determined: the skill should say that and stop. The file explains that "A named gap is useful; a fabricated zero is worse than silence." A fabricated zero gets acted on, it says, and the plugin's outputs go to customers, auditors and quality managers.